A travel planner splits each trip among several agents working in one session: one handles flights, another hotels, a third restaurants. The app's progress board listens for notifications, but when one arrives the developer has to guess from timing which agent's row to update.

Claude Managed Agents webhooks carry the answer in the event. A webhook is a notification sent to the application when something happens. As of June 9, 2026, the `session.thread_*` webhook events, meaning those whose names begin with `session.thread_`, include a `session_thread_id` field. It identifies the multiagent thread that triggered the event, where a thread is one line of work within a multiagent session.

The handler reads `session_thread_id` from each of these events and keys the board's rows on that value. Events from the same thread then update the same row, and the timing guesswork can be deleted.